**My understanding is that /revise-claude-md can suggest edits to .claude.local.md as well as CLAUDE.md, and that you run it once the work is done. Right?**

Yes on both points. The `/revise-claude-md` command, part of the CLAUDE.md Management plugin in the Claude marketplace, suggests updates to whichever file is appropriate, either a CLAUDE.md file or a .claude.local.md file. The plugin's listing says to run it after a productive session in order to capture new insights, such as bash commands you discovered or environment quirks you encountered. Its suggestions appear as diffs, and the plugin applies them only with your approval.